**From someone with years of job-queue experience:** "In most systems I've used, you cancel a blocked task before you shelve it. So in a Claude Managed Agents multiagent session I always interrupt first and archive second. Is that the right habit?"

**Expert reply:** It is more than you need. In Managed Agents (beta), archiving requires an idle thread, and `requires_action`, the state of a thread parked on a pending tool call, already qualifies as idle. You can archive such a thread straight away. The `user.interrupt` step matters only when the thread is actually running. Check for one exception: a thread belonging to a dynamic workflow run can't be archived while that run remains open, even if it is waiting on a tool call.